**Q: I named a service account when I connected Google Cloud to Claude Tag's federated agent access. The attribute condition and issuer look right, but Claude still reports `injection failed`. Did I miss a permission?**

Possibly. When the connection names a service account, the token exchange is followed by impersonation of that account, and Google can refuse that step separately. The federated identity must hold a role on the service account that allows `iam.serviceAccounts.getAccessToken`. One such role is `roles/iam.workloadIdentityUser`.

The IAM Service Account Credentials API entry in Cloud Audit Logs covers the impersonation, but it is a Data Access audit log, which Google keeps off by default. This check applies only if you named a service account.